Before shipping an iOS or macOS app that calls Claude Opus 5.6 or a Claude Fable model, go over the privacy details you give the App Store. Data retention of 30 days is a requirement of those models. The check became relevant on January 5, 2027, the day these models opened to apps on the two Apple platforms that use App Attest.